A developer building a warehouse inventory assistant was blocked from the Claude Console and sent an access request from Google's block page. The administrator asks whether she has to add the app from scratch by client ID.

She doesn't. For Claude Models on Google Cloud (Anthropic managed), the Google Admin console has two shorter paths, both under **Security > Access and data control > API controls**, for an administrator with the **Service Settings** privilege:

* When someone has requested access, as here, she clicks **Apps pending review**, points to the app, and clicks **Configure access**.
* When the app already appears under **Configured apps** after she clicks **Manage App Access**, she points to it and clicks **Change access**.

Either way, she then makes the same choices as for a new app: **Scope**, which sets who is covered, and **Access to Google data**.